If Claude Code can't load managed settings that the organization requires, it refuses to start, and a TypeScript Agent SDK application (v0.3.274 or later) sees `remote_settings_required_unavailable` in the result's `startup_failure_reason` field. Other managed settings problems share a separate value. Unreadable managed policy settings, a pin that names no organization, and managed model restrictions under which the Default option has no permitted model all come back as `managed_settings_invalid`.